Whether a Windows app wants everyone's video, the active speaker's, its own, or one named person's, each case has its own recipe in the Zoom Meeting SDK. Everyone means looping over `participantList`, the list of participant user IDs, and subscribing to each entry. A named person means looping and comparing `GetUserName()`. The active speaker comes from `IMeetingVideoController()->GetActiveVideoUserID()`, and the app's own user comes from `IMeetingParticipantsController()->GetMySelfUser()->GetUserID()`. These four options appear in Step 3 of the Zoom plugin's raw video capture guide for Windows.